A typo or a guessed keyword in `fallbacks` earns a 400 from the Claude API with the text `fallbacks: Input should be a valid array`. The wording mentions only arrays, yet the server-side fallback beta accepts two kinds of value for this field. One is a list of entries. The other is a single specific string, which needs `server-side-fallback-2026-07-01` rather than the `server-side-fallback-2026-06-01` beta, and that string is `"default"`.